Yuki, a build engineer, opens Claude Code inside a repository mirror on a CI machine. Her skill runs `` !`git status --short` `` to gather context and pre-approves it in `allowed-tools`, yet the invocation aborts here while working in her normal checkout.

The folder's layout is the cause. Claude Code considers a folder to look bare when it holds a `HEAD` file directly beside `refs` or `commondir`. When the closest repository at or above the working directory looks bare, Claude Code ignores a skill's `allowed-tools` frontmatter for a Bash command that contains `git` or that it can't parse. Outside auto mode, an injected command (one written as `` !`<command>` `` that runs as the skill loads) aborts the skill unless its permission check returns allow.

Since Yuki trusts this folder, she runs `/permissions` in the session and allows the command there.